Deshawn's review bot checks out each pull request into its own worktree and runs an agent there. He wants every run to use the agent configuration from the team's main checkout, not whatever version a branch happens to contain.

The TypeScript Agent SDK option `projectConfigRoot` fits, and it requires Claude Code v2.1.275 or later. It is the absolute path of the trusted checkout that `cwd` is a worktree of.

```typescript
const options = {
  cwd: "/srv/worktrees/pr-412",
  projectConfigRoot: "/srv/repo",
};
```

With these options passed to `query()`, Claude Code reads project settings, `.mcp.json`, and the project's `.claude/` commands, agents, skills, workflows, routines, and output styles from `/srv/repo` instead of `cwd`. It also sets `CLAUDE_PROJECT_DIR` to that directory.

Not everything moves. `CLAUDE.md` files and `.claude/rules/` still load from `cwd`, so the pull request's versions of those are the ones in effect.